Noor runs a small bookkeeping practice on Claude's Free plan. She already linked Claude to her invoicing service through a server address the vendor gave her, and now she wants to link her time-tracking tool the same way.

What she set up is a custom connector, which connects Claude to a remote MCP (Model Context Protocol) server hosted on the internet. Custom connectors work on Claude, Cowork, and Claude Desktop, and they are offered on the Free, Pro, Max, Ultra, Team, and Enterprise plans. The Free plan, however, allows only one custom connector, and her invoicing link already fills that slot. The one-connector cap is stated for Free users only, so a second custom connector isn't possible while Noor stays on Free.